**I assumed the feed is best effort: under a fault it ships the event first and skips the log index. Should my verifier tolerate recent index-less events?**

That assumption is backward. While your organization is enrolled in Access Transparency and its transparency log (beta) exists, each event goes into the log first, and only afterward does the Compliance API Activity Feed serve it. Should a fault stop the feed from obtaining `transparency_log_leaf_index`, the feed holds the event back instead of serving it without the field. Nothing is lost during the delay, since the event already sits in the log. After the fault is remediated, it shows up on the feed with its index.

So a fault looks like a late event, not an index-less one. An event dated after your log's creation and inside an enrolled period is not expected to lack the index.